**Is sandbox run time folded into `output_tokens`? I'm trying to make sense of the `usage` block.**

No. On the Claude API, execution time for the code execution tool is tracked separately from token usage, so `input_tokens` and `output_tokens` count tokens only. Code execution activity has its own place in the response: a `server_tool_use` object nested inside `usage`.

```json
{
  "usage": {
    "input_tokens": 105,
    "output_tokens": 239,
    "server_tool_use": {
      "code_execution_requests": 1
    }
  }
}
```

This response consumed 105 input tokens and 239 output tokens, and `code_execution_requests` is 1. Keep in mind that billing, when it applies, is based on execution time with a 5-minute minimum. Code execution has no extra charge if the request includes `web_search_20260209` or `web_fetch_20260209` or a later version.